An engineer at an online furniture retailer built a small HTTP wrapper to read records of the company's Claude use. It sends only the key. The first endpoint he tried answered normally, yet a second one returned HTTP 400 through the very same wrapper.

The inconsistency comes from the missing `anthropic-version` header. Endpoints of the Claude Compliance API, which all live under `/v1/compliance/*`, do not treat its absence alike. Some reject the request with a 400 `invalid_request_error`. The others accept it and process it as version `2023-06-01`. An early success therefore doesn't show that the header is optional.

He should add the header to the wrapper itself, set to an available version:

```bash
-H "anthropic-version: 2026-10-21"
```

With that cURL option or its equivalent always present, the same code works on every Compliance API endpoint.